On a Linux computer where Claude Desktop silently migrates nothing to Claude Enterprise, one possible cause is that the app ignored every managed key, including the one that turns the migration on. Wrong ownership, wrong permissions, or invalid JSON are examples of what makes Claude reject the file holding those keys. The evidence is in `~/.config/Claude/logs/`, where a search of `main.log` for `managed-settings.json` is the way to check. The file in question is `/etc/claude-desktop/managed-settings.json`.